Hevy is a mobile app for tracking gym workouts. Within the app, a user logs the exercises performed along with the sets, reps and weights for each one. Hevy also lets users build workout routines and track their progress over time. The app has a listing in the Claude marketplace, where it can be added to Claude.